**Got the matching part of my GitHub Actions rule figured out. What else belongs in it, like scope or expiry?**

A Workload Identity Federation rule for the Claude API also has a name, an issuer, a target, a workspace, a scope and a token lifetime. With the `match` object left out for brevity, an example rule reads:

```json
{
  "name": "gha-main",
  "issuer_id": "fdis_...",
  "target": {
    "type": "service_account",
    "service_account_id": "svac_..."
  },
  "workspace_id": "wrkspc_...",
  "oauth_scope": "workspace:developer",
  "token_lifetime_seconds": 600
}
```

`issuer_id` refers to the GitHub federation issuer you registered (prefix `fdis_`), and `target` names a service account (prefix `svac_`). The workspace ID starts with `wrkspc_`. This example uses the `workspace:developer` scope and a lifetime of 600 seconds. The same values work in the Claude Console wizard and the Admin API.